**Q: I've always cached the client's capabilities at initialization and reused them. Is that still right for MCP 2026-07-28?**

No. In Model Context Protocol (MCP) version 2026-07-28, a client declares its capabilities on each request rather than once at initialization. They go in the request's `_meta` under the required key `"io.modelcontextprotocol/clientCapabilities"` and describe the client for that specific request only. Servers MUST NOT infer capabilities from prior requests, so drop the cache and read the key every time.

A client that supports no optional capabilities still has to send the key, with an empty object as its value:

```json
"io.modelcontextprotocol/clientCapabilities": {}
```

When your server sees `{}`, treat the request as supporting no optional capabilities, even if an earlier request declared some.